**Questions and answers about asking Claude for Blackbaud data**

*Where is the Blackbaud plugin found?*
It is listed under the name Blackbaud in the Claude marketplace on claude.com, where it is offered as a way to search, explore and query Blackbaud data.

*What can a user do with it?*
A user can query Blackbaud data, explore it and combine it, all directly from Claude.

*How does a user make a request?*
The plugin's marketplace listing says that users ask natural questions. It describes the replies as live answers.

*What powers those answers?*
The listing attributes them to Blackbaud's SKY API and MCP integration.

*Is programming required?*
According to the listing, no. It states that the Blackbaud MCP server, which brings a user's nonprofit data into Claude's AI workspace, securely surfaces constituent details, event records and donation insights without the user writing any code.

*How many tools does the plugin provide, and what are they called?*
There are six. The constituent pair is `search_for_constituent_by_name` and `get_constituent_details`. The event pair is `search_for_event_by_name` and `get_event_details`. The last two are `get_gift_details` and `generate_content`.

*Which tool names refer to searching by name?*
Two of the six do, one for constituents and one for events. The gift tool, `get_gift_details`, is named for details and has no matching search tool in the list.